No business or industry came to mind for KPMG's Todd Lohr that will escape some level of disruption from AI, which is why he called "wait and see" unlikely to be sustainable for most organizations. His recommendation to leaders considering frontier models, given in an interview Anthropic published on November 23, 2026, was to set guardrails early enough that they can move faster, and to keep deployment safe, secure, and matched to their business strategy and goals. He summed it up as having to "adopt and secure at the same time."